# How to handle a streamed turn of computer use calls

These steps apply to the Claude Messages API with `computer_toolset_20260801`, and equally with `browser_toolset_20260801`. Both are client toolsets: a single `tools` entry provides several Anthropic-defined member tools, and your application executes them.

1. **Check your headers first.** If shared request code attaches the `fine-grained-tool-streaming-2025-05-14` beta header, leave it off these requests. With a client toolset the API refuses it and returns an `invalid_request_error`.

2. **Read each input in one piece.** While streaming, a member's `input` comes as a single, complete `input_json_delta`. There are no partial pieces of a member's input to join.

3. **Keep the calls in sequence.** A turn can contain more than one member call. Together they form a batch action, and your application runs them in order.

4. **Screen out disabled members.** Setting `enabled` to false for a member in the entry's `configs` takes it out of the tools Claude receives. If a `tool_use` block names that member regardless, answer with an error `tool_result`.

5. **Label results correctly.** Member calls carry a `toolset_name` of `computer` or `browser`. Results for those calls echo `toolset_name`, and results for other tools do not.

In Python, the ordering and screening can look like this, where `run_member` and `error_result` are your own helpers:

```python
results = []
for call in member_calls:  # keep the order of the turn
    key = (call["toolset_name"], call["name"])
    if key in disabled_members:
        results.append(error_result(call))
    else:
        results.append(run_member(key, call["input"]))
```